**Checking the workspace that an API key resolves to**

Suppose a developer is handed an API key and wants to confirm which workspace it resolves to. Making a Claude API request and reading the response headers answers the question, and the same approach works for an access token. The ID to look for starts with `wrkspc_`, and it is reported even when the credential resolves to the organization's default workspace. Since August 11, 2026, this value has been carried in the `anthropic-workspace-id` header.